**`["acme/api-v1"]`, `["acme/api"]`, or both after a name is reused**

These are three write access lists you might send to a Claude Tag Bundle that holds `acme/api` after that repository becomes `acme/api-v1` and another repository takes `acme/api`. Sending `["acme/api-v1"]` changes nothing. Sending `["acme/api", "acme/api-v1"]` grants both repositories. Sending `["acme/api"]` returns `repository_renamed`, mapping `acme/api` to `acme/api-v1`. To end with only the newcomer, send both entries first and `["acme/api"]` in the following request. This is Update Bundle Repositories behavior in the Claude Tag API (beta, Claude Enterprise organizations only).